**Claude Home Screen widgets: which devices and plans?**

They are in beta in the Claude app for iPhone and iPad on iOS 26.4 and later, and in the Claude app for Android 12 and later. The eligible plans are Pro, Max, and Ultra, and the Claude changelog entry of December 14, 2026, lists the account type as Individual. Both requirements apply, so you need a supported operating system version as well as one of those three plans. If you meet them, update the app and ask Claude in a chat to make a widget for your Home Screen.